**`stop_reason == "tool_use"`**

`stop_reason` is a field on the message object returned by `client.messages.create` in the Anthropic Python SDK. The Claude Cookbook recipe "Using a calculator tool with Claude" (April 3, 2024) compares it with `"tool_use"` to learn whether Claude wants a tool called. On a match, the application runs the calculator and makes a second request. With any other stop reason, the recipe treats the first response as the final answer.

```python
if message.stop_reason == "tool_use":
    ...  # run the tool and send the result back
else:
    response = message
```